**What to do after "Couldn't reconnect to your Remote Control session"**

This Claude Code message, shown when resuming a conversation fails to restore Remote Control (its connection to claude.ai/code or the Claude mobile app), leaves two ways forward. Run `/remote-control` to retry the connection. Alternatively, start a new session with `claude --remote-control`, which creates a new Remote Control session. Until you do either, the local session keeps running without Remote Control.